**A hook can run outside the launcher's sandbox**

Even when an organization's launcher confines Claude Code on macOS, a sandboxed command can write a worktree hook into the repository's Claude Code settings. Claude Desktop on 3P, not the launcher, runs that hook, so it executes outside the organization's sandbox. Worktree hooks that come from a user's plugin run outside it too. An administrator closes this route in Claude Code's managed settings by setting `allowManagedHooksOnly` to `true`, keeping in mind that worktree hooks aren't the only thing this key stops.